**The ElicitationResult hook event in Claude Code**

An MCP elicitation is a request in which an MCP server asks the user for input, which Claude Code normally shows as a dialog. Hooks are user-defined handlers that Claude Code runs at set points in a session, and `ElicitationResult` is the event that fires once the user has responded to such a request. At that moment the answer has not yet gone back to the server, so a hook can observe it, modify it, or block it.

One path skips the event entirely. If an `Elicitation` hook answers the request on the user's behalf, Claude Code sends that answer to the server without running any `ElicitationResult` hooks.

The `matcher` for this event is compared against the MCP server's name, so a hook can be limited to one server. A matching hook receives the common input fields together with `mcp_server_name` and `action`, and optionally `mode`, `elicitation_id`, and `content`:

```json
{
  "session_id": "abc123",
  "transcript_path": "/Users/.../.claude/projects/.../00893aaf-19fa-41d2-8238-13269b9b3ca0.jsonl",
  "cwd": "/Users/...",
  "hook_event_name": "ElicitationResult",
  "mcp_server_name": "my-mcp-server",
  "action": "accept",
  "content": { "username": "alice" },
  "mode": "form"
}
```

Here the user accepted a form from `my-mcp-server` and entered `alice` as the username.

A hook that only wants to watch exits with code 0 and prints nothing, and the server gets the user's response unchanged. Changing or blocking the response takes exit code 0 plus a printed `hookSpecificOutput` object that carries an `action`. The `action` field is mandatory in practice, because Claude Code ignores a `hookSpecificOutput` object that lacks one.